**What blind spots does the Claude Tag API have when I'm hunting for ways around a block?**

Two. Read-only domain entries (`read_only` is `true`) can have their own priority, which changes their place in the order of precedence and which the API doesn't show. And the API can't read a Slack channel's own Bundle, so you have to check each of those in claude.ai.

To find every exception to a block on, say, `api.example.com` in an Anthropic-hosted environment, also go through:

- each Bundle's allow entries, wildcard ones like `*` and `*.example.com` included
- each Bundle's credentials
- each channel's environment, since it controls some requests that domain entries don't cover

The API is a beta for Claude Enterprise organizations only.